The `investigation-query` skill, part of the `employment-legal` plugin in Anthropic's claude-for-legal repository, states its intended use in its own description: "Use when the attorney needs to query the investigation record without re-reading every entry." The record in question is an open investigation log, and the skill takes the attorney's question and answers it against the entries in that log.